A QA engineer, Felix, tests a bug-triage plugin for Claude Code. He wants to confirm that Claude files issues with a title and a priority the tracker accepts, and he wants a believable confirmation to come back without touching the live tracker.

A mock file in `claude plugin eval` (Claude Code v2.1.269 or later) stands in for one MCP tool. For the `create_issue` tool on the server named `tracker` in the plugin's MCP configuration, Felix saves this as `evals/mocks/tracker/create_issue.md`:

```markdown
---
expect:
  title: string
  priority: [low, medium, high]
---

Created issue #4821: {{input.title}}
```

The `expect:` block checks the input that Claude sends; a call that violates it aborts the run with score 0. The body is what Claude receives, with `{{input.title}}` echoing the title from the call.